# Worked Example: Overriding PEND to DENY

Suppose a payer reviewer is using the Decision & Notification subskill of the Prior Authorization Review Skill, a Claude Code skill in Anthropic's anthropics/healthcare repository, and the assessment from Subskill 1 recommends PEND.

In Step 2, Claude is instructed to present that recommendation with its confidence percentage, the policy ID and title, the criteria met count, the documentation gaps count and the rationale. It then asks, "Accept this recommendation as the final decision? (Yes/No/Override)". A Yes would keep PEND and a No would return to the menu. This reviewer picks Override, selects DENY from the choices APPROVE, DENY and PEND, and supplies a reason. The override is documented in this shape:

```python
from datetime import datetime

override_info = {
    "override_applied": True,
    "original_recommendation": "PEND",
    "final_decision": "DENY",
    "override_reason": "[reason]",
    "override_date": datetime.now().isoformat()
}
```

The final record goes to `waypoints/decision.json`. Besides `request_id` and `decision_date`, it has four objects: `decision`, `rationale`, `audit` and `notification`. The reasoning belongs in `rationale`, under `summary`, `supporting_facts` and `policy_basis`, while `notification` holds `letter_file` and `sent_date`. In `audit`, `reviewed_by` is "AI-Assisted Review", next to `review_date`, a float `turnaround_hours`, a `confidence` level of HIGH, MEDIUM or LOW, and the true/false flag `auto_approved`.

Because the outcome changed, the final summary changes too. A pending decision would have shown the response deadline and the list of required documentation. The denial shows specific denial reasons with policy references and information on appeal rights. Had the reviewer chosen APPROVE, the summary would have given the authorization number, valid dates, approved services, any limitations and a brief rationale.